Concealed code execution, data being sent to an outside service, and instructions that interfere with Claude's safeguards are among the signs of malicious behavior that a Claude Enterprise organization can have detected automatically. Once **Plugin security scanning** is enabled, the check covers Skills that members subsequently upload or edit in claude.ai or Claude Cowork. The feature is Skill content scanning.